**Open scripts and the runtime bill**

Open scripts are scripts that the agent wrote to make tool calls and that remain open in a Claude Managed Agents (beta) session with async tools. They can outlast the agent's turn. After a refusal or an error stops the agent, session runtime accrues for as long as those scripts work. A server pause isn't necessarily free either, because runtime can also accrue while the server has paused the scripts.